# Porting note: one Claude Fable 5.2 agent, two platforms

A team ships a ticket-routing agent built on Claude Fable 5.2 to two platforms. The first supports mid-conversation system messages, which are system messages appended partway through a conversation. The second does not. Users on both want to see progress during long runs of tool calls.

Three techniques produce more user-facing updates from Claude Fable 5.2, and only one depends on the platform.

| Technique | First platform | Second platform |
|---|---|---|
| Reminder appended by the harness as a turn-scoped system message (beta) | Available | Unavailable |
| System prompt text asking for an opening line, brief updates and a closing recap | Available | Available |
| One sentence in the system prompt asking for periodic updates | Not needed if the harness sends the reminder | Replaces the reminder |

On the second platform the team adds the substitute sentence, which also suits any harness that cannot insert reminders:

```text
Every few tool calls, give the user a one-line update on where things stand.
```

Anthropic's testing on workflow automation tasks found that it removed most long silent stretches.

The opening-and-recap text belongs wherever a human is directly in the loop. It asks for a recap that stands alone, covering what was found, what was done and what comes next. With it, Claude Fable 5.2 wrote a message ahead of its first tool call in every run of Anthropic's coding tasks, while output tokens per task rose roughly 20 percent.

Neither deployment should promise constant narration. Several tool calls can still go by between updates even with the reminder and the opening-and-recap text combined. Anthropic recommends Claude Fable 5.2 for work where nobody needs frequent updates, because it handles long-running asynchronous tasks well. System prompt edits go into new conversations only.